**Event-specific fields in Claude Code hook input**

Event-specific fields are the parts of a Claude Code hook's stdin JSON that depend on which event fired. The hook-development skill in Anthropic's plugin-dev toolkit lists them as follows:

- PreToolUse and PostToolUse: `tool_name`, `tool_input`, `tool_result`
- UserPromptSubmit: `user_prompt`
- Stop and SubagentStop: `reason`

Prompt-based hooks, which are evaluated by an LLM, access these fields with variables such as `$TOOL_INPUT`, `$TOOL_RESULT` and `$USER_PROMPT`.